**Two storage fields in the EFS settings. Two buckets?**

*I see "Sealed Safety Data storage" and "Safety Case and Transcript storage." I was about to provision one bucket per field.*

Provision one and select it in both fields when the workspace uses both. In Enterprise Frontier Safeguards (EFS, in beta), **Sealed Safety Data storage** is for prompts, responses and model reasoning encrypted in Anthropic's format, which your team can't read. **Safety Case and Transcript storage** is for Safety Cases and Transcripts, the readable copies of prompts and responses. Choosing a different bucket for the second field is risky: the save can succeed while that bucket still might not receive Transcripts and Safety Cases.